**Where do I change the idle limit? We run some workers with the CLI, some from Python, and some through the Helm chart.**

Each has its own setting, and the starting values aren't all the same. For self-hosted workers in Claude Managed Agents (beta), the idle limit is how long a worker waits on an idle session before it finishes with it.

| Worker | Starting limit | Setting |
| --- | --- | --- |
| `ant` CLI worker | 60 seconds | `--max-idle` |
| `EnvironmentWorker` (SDK) | 60 seconds | `max_idle` in Python, `maxIdleMs` in TypeScript, `MaxIdle` in Go |
| `cma-sandboxes` Helm chart | 30 minutes | `sandbox.idleTimeout` |

The Helm chart is the exception: it starts its workers with 30 minutes rather than the 60-second default, and you adjust that in the chart's setting.